**Q: I'm new to Claude Managed Agents. How do I let my agent use GitHub's MCP server?**

Declare the server and enable its tools when you create the agent. An MCP server is an external service implementing the Model Context Protocol; an `mcp_toolset` entry exposes that server's tools to the agent. The `mcp_server_name` in `tools` must match the `name` in `mcp_servers`. In the Anthropic Python SDK these calls live under `client.beta`:

```python
from anthropic import Anthropic

client = Anthropic()
agent = client.beta.agents.create(
    name="cookbook-operate",
    model="claude-sonnet-5-5",
    system="You navigate GitHub repositories on behalf of the logged-in user.",
    mcp_servers=[
        {"type": "url", "name": "github", "url": "https://api.githubcopilot.com/mcp/"}
    ],
    tools=[
        {
            "type": "mcp_toolset",
            "mcp_server_name": "github",
            "default_config": {
                "enabled": True,
                "permission_policy": {"type": "always_allow"},
            },
        }
    ],
)
```

No token appears in the agent definition. Credentials are wired in at session creation through a vault.